When an agent pauses for a person to reply, its Claude API prompt cache can expire before the next request arrives, causing a miss. The option built for this case is the 1-hour cache duration. Choosing it raises the write multiplier from 1.25x to 2x of base input price, so avoided misses are its only source of savings. If people usually take longer than an hour to respond, the entry expires anyway and the default duration is the cheaper setting.